**Can I give my environment helper script arguments in Claude Desktop on 3P, an API key for instance?**

Arguments yes, the key no. In a `stdio` entry of `managedMcpServers`, `envHelperArgs` is a string array passed in order to the `envHelper` script; unset passes none.

```json
"envHelperArgs": ["--profile", "staging"]
```

Secrets don't belong there, since arguments show up in the app log and to other processes on the device. An argument cannot be empty or contain a double quote, a percent sign or a control character. Make the script fail when a needed argument is missing, because an app version that doesn't know the setting passes none. A value delivered by a bootstrap server needs user approval unless machine-scoped device management set that server's address; `trustBootstrapDelivery` overrides that default.